**Non-managed `PreToolUse` hooks in the Claude Code mod chain**

`PreToolUse` hooks from any settings file other than managed settings, and from plugins' `hooks/hooks.json`, count as part of Claude Code's own behavior during a tool call. They run only after the last mod calls `next`, the function that passes an event down the chain. Two consequences follow for a mod's `tool.call` hook. If it answers the event without calling `next`, these `PreToolUse` hooks don't run. If it does call `next`, their decision shows up in the result that `next` returns.